Migration steps for Claude Files API integrations appear on the same page that explains upload, download, expiration and supported file types: `https://platform.claude.com/docs/en/build-with-claude/files.md`. To tell whether those steps concern a given project, a developer can search its code for the identifier that they migrate from, which is `files-api-2025-04-14`.